Filling in every optional field feels thorough to Tomás, who is setting up keyless CI access to the Claude API for a school lunch ordering app. His pipeline deploys to one workspace and uses the CI service's ordinary tokens.

Two of those fields on the Workload Identity Federation rule should stay unset. `audience` belongs on a rule only when the workloads mint tokens with a custom audience, and his don't. `applies_to_all_workspaces` is for a rule that must apply to every workspace in the organization. In all other cases `workspace_id` is preferred.

With Anthropic's Terraform provider, his `anthropic_federation_rule` resource includes this line, which ties the rule to the one workspace:

```hcl
workspace_id = anthropic_workspace.lunch.id
```

Here `anthropic_workspace.lunch` is the workspace resource that the same configuration creates.